**One place to find MCP servers for any Claude product**

Someone who uses Claude on the web, on a phone, and in Claude Code doesn't need a separate list of MCP servers for each one. A single catalog covers claude.ai, Cowork, Claude Desktop, Claude Mobile, and Claude Code, and the servers in it, known as connectors, work across all five. That shared catalog is named the Connectors Directory.